**Q: So the validate-data skill in Anthropic's Data Analyst plugin ends with a pass or a fail, yes?**

A: No, it uses a three-level confidence scale. "Ready to share" means that the analysis is methodologically sound, its calculations are verified and its caveats are noted; there may be minor suggestions, but nothing blocking. "Share with noted caveats" means that the analysis is largely correct but has specific limitations or assumptions that must be communicated to stakeholders, and the skill tells Claude to list the required caveats. "Needs revision" means that specific errors, methodological issues or missing analyses should be addressed before sharing, and the required changes are listed in priority order.